**Q: I want a kill switch for Claude's SDK refusal retries. Two options accept an empty list. Which one do I empty?**

A: Empty the fallback list. In the client-side refusal fallback middleware (beta), an empty fallback list turns the middleware off, which is the switch you're after.

The other option, `betas`, does something different. It exists in the Python, TypeScript, C#, Java and Ruby SDKs and holds the betas added to each request that the middleware handles. Setting it to an empty list means no betas are sent, and refusals then arrive without a credit token. That isn't the off switch: on non-streaming requests, for example, the middleware retries every refusal with or without a token.

| Empty setting | Effect |
| --- | --- |
| Fallback list | Middleware is off |
| `betas` | No betas sent, no credit token on refusals |